**Q: My teammate wants to add parallel agents and an evaluation loop to our pipeline from day one, since we can. What would Anthropic say?**

Anthropic's stated best advice, in "Common workflow patterns for AI agents—and when to use them" (March 5, 2026), is to start with the simplest pattern that works and match pattern complexity to actual requirements. Parallel processing should be added when concurrent execution provides clear benefits, not merely because it is possible. Evaluator-optimizer loops, where one agent critiques another's output for revision, belong only where they improve output quality in a way you can measure. If a sequential workflow handles the use case, skip parallelization; if first-attempt quality is good enough, skip the loop.